**Do streaming refusals need to be enabled?**

*New here. I read that Claude responses can be stopped partway through a stream for safety reasons. Is that something I opt into, or will it happen in my app by default?*

There is nothing to enable. Streaming refusals are always on, both in the Messages API and in Managed Agents. A streaming refusal happens when safety classifiers, which check a response while it streams, stop it for a possible policy violation.

Build the detection in from the start. With the Messages API, look for `stop_reason` `"refusal"` when the stream ends. With Managed Agents (in beta on the Claude API and Claude Platform on AWS), read the `session.status_idle` event and treat the turn as refused if `stop_details.type` or `stop_reason.type` is `"refusal"`.